Podcast producers open each editing session with a templated first message that includes the episode's notes file. A designer rewords the template, and the code rebuilds that first message on every call, old sessions included.

On the Claude API, preserved thinking ties each `thinking` block to the conversation before it, so a running session's opening message should stay exactly as last sent. The new template belongs in new sessions.

The exception is deliberately moving a file or stored memory out of the opening message or out of `system`, for instance because other people can edit it. That move invalidates all of the session's earlier thinking; on 2026-12-16 the Claude API returned a 400 for it with `prefix_mismatch_behavior` set to `"error"`. A team that makes the move deletes all earlier `thinking` and `redacted_thinking` blocks once, between tool rounds, and records that deletion.